**The layers around one session pod in `cma-sandboxes`**

Several separate mechanisms contain a Claude Managed Agents (beta) session that runs on your Kubernetes cluster through `cma-sandboxes`, the Helm chart that Anthropic publishes with its images. Each depends on something specific.

**Credentials.** The chart's dispatcher polls the environment's work queue and gives each session a pod. It alone holds the environment key, so the key isn't present in session pods.

**Runtime.** Every pod runs under gVisor and has its own filesystem and resource limits. The cluster needs nodes that run gVisor before the install, along with the Agent Sandbox controller (the Agent Sandbox add-on on Google Kubernetes Engine).

**Network.** Pods sit behind the chart's network policies, which require a network plugin that enforces NetworkPolicy. The chart blocks the private address ranges on its own. Any other address of yours that sandboxes must not reach goes in the values file:

```yaml
egress:
  clusterCIDRs:
    - 203.0.113.10/32     # your cluster's Kubernetes API endpoint
  cmaServer:
    public: true          # the Claude API has a public address
```

The entry under `egress.clusterCIDRs` is the cluster's Kubernetes API endpoint in CIDR form, and you substitute your own address. On some clusters `egress.clusterIsPrivate: true` takes the place of the list; the install guide on GitHub states when. The value `egress.cmaServer.public: true` records that the Claude API has a public address.

**Teardown.** The network layer can disappear while pods are still alive. A bare `helm uninstall` deletes the policies and leaves sandboxes running without them. Follow the order that the guide gives under Removal: the dispatcher is stopped and the sandboxes are deleted before the chart is removed.